A PHP project that will talk to the Claude API gets two dependencies from Composer: Guzzle at version constraint `^7` and the Anthropic PHP SDK, whose package name is `anthropic-ai/sdk`. Both go into a single command.

```bash
composer require "anthropic-ai/sdk" "guzzlehttp/guzzle:^7"
```

Once they are installed, the script begins by pulling in the autoloader:

```php
<?php
require 'vendor/autoload.php';
```

If that script is saved as `quickstart.php`, typing `php quickstart.php` in the project directory runs it.